**If I drop the refused output from my retry, the earlier server tool calls won't run a second time, right?**

They can. In a retry on another model after a refusal with Resumable Messages (beta on the Claude API, header `resumption-2026-10-08`), a `messages` array that has none of the turn's complete blocks makes the other model start the turn again, and server tools can run again as part of that. The same thing happens when no block had completed before the refusal.

For this kind of retry, discard the turn's blocks. Also look at how the first request of the turn sent `container`, and send it the same way in the retry.